Exposing unrelated task IDs through a badly scoped listing was a risk in the `2025-11-25` tasks specification of the Model Context Protocol (MCP). The Tasks extension, `io.modelcontextprotocol/tasks`, closes that path, so the existence of one caller's tasks is not accidentally leaked to a different caller. SEP-2663, created on 2026-04-27, discusses the point as cross-caller correlation and attributes the improvement to one omission: the extension has no `tasks/list` method.